Claude Opus 5.6 is the current model in Anthropic's Opus line, and it is the suggested destination for applications that still run on Claude Opus 4.8. The older model has become a legacy model. That label does not switch it off: Claude Opus 4.8 remains available under the model ID `claude-opus-4-8`. Developers are nevertheless advised to consider migrating, and Anthropic provides a migration guide covering what changes between Claude Opus 4.8 and Claude Opus 5.6.